Legacy ZDR (legacy zero data retention) is not, by itself, a filter on Claude API requests. A request to a feature marked "No" goes through unless the feature eligibility table says otherwise. Such features are stateful: the Batch API stores jobs, the Files API stores files, and code execution runs in persistent containers. Their data is retained under each feature's documented policy, so using one is a choice to step outside Legacy ZDR for that specific data.